A graduate student working through a workshop exercise added some notes by hand to the folder where the program stores what Claude remembers. After running the program again, the notes were gone, and the student suspected a bug.

The behavior is intentional. In the building-blocks code-along of Anthropic's cwc-workshops repository, `06_memory.py` wipes and recreates `./sutro_memories/` on every run, on purpose. The script demonstrates the memory tool, which is client-side: Claude asks to `view` and `create` files under `/memories`, and the developer's code decides where they land. It also turns on context editing, which drops old tool results server-side once a conversation gets long.

```bash
python 06_memory.py
```

One run holds two sessions: a Saturday debrief, then a brand-new conversation a week later that reads what the first wrote. Anything the student wants to keep should be copied out of `./sutro_memories/` before the next run.